A lock on an organization group setting in Claude for Government Config reaches the people that the group's settings apply to. Organization group settings cover people who belong to both a directory group and the organization. Only three lists can be locked at this level: **Allowed connectors**, **Approved plugin sources**, and **Blocked plugin sources**. Locking is done by expanding the setting, choosing **Must use this value**, and saving.